Change can reach an app built on `@zoom/rivet` from three places: the package's own releases, the Zoom API and event payloads underneath it, and the configuration and scopes of the Marketplace app. Each of these gets its own check during an upgrade, and the three run in parallel. This way of handling a Rivet upgrade is laid out in the rivet-sdk skill of the partner-built Zoom plugin, which lives in the anthropics/knowledge-work-plugins repository on GitHub.